Plan on 325 seconds before a hung call reports failure if your Python self-hosted worker wraps an MCP server and its MCP client has no timeout configured. In Claude Managed Agents (beta), such a call is converted to an error tool result solely by a fallback limit, so nothing is reported as an error for it sooner. With the Python SDK, that fallback, or backstop, is the worker's tool call limit.